platform.claude.com/docs is the address of the Claude Platform documentation. Anthropic launched this new documentation platform on November 19, 2025, placing the docs side by side with the Claude Console to provide a unified developer experience. It replaced the earlier docs site, docs.claude.com, which redirects to the new location.